The Vani by Zoho plugin for Claude has three file and media tools in its marketplace tool list: `createFile`, `createPicture` and `createAudio`. Their names refer to files, pictures and audio respectively. They are listed together with the plugin's tools for diagrams, databases, Spaces and teams. The plugin's stated purpose is to create diagrams, visualize workflows and manage Spaces in Vani.